Oliver teaches an evening course in web development. His class has finished a small MCP server for Cloudflare Workers, and he wants students to try it on their own laptops first, then put it online and know which address to hand to friends who use Claude.

The `build-mcp-server` skill in Anthropic's mcp-server-dev plugin gives one command for each step:

```bash
npx wrangler dev     # → http://localhost:8787/mcp
npx wrangler deploy  # → https://my-mcp-server.<account>.workers.dev/mcp
```

`npx wrangler dev` serves the project locally at `http://localhost:8787/mcp`. `npx wrangler deploy` publishes it and prints the live URL, which has the form `https://my-mcp-server.<account>.workers.dev/mcp` for a project named `my-mcp-server`. That printed URL is the one that users paste into Claude, so Oliver tells each student to copy it from the terminal after deploying.